**Setup steps for the Chat SDK × Managed Agents quickstart**

The quickstart in `managed-agents/chat-sdk` of `anthropics/claude-quickstarts` requires Node 22.9 or later and `@anthropic-ai/sdk` 1.0 or later. Four commands, run in this order, bring it up:

```
cp .env.example .env
npm install
npm run setup
npm run dev
```

After the copy, add Anthropic auth. After `npm run setup`, paste the printed `CLAUDE_AGENT_ID` and `CLAUDE_ENVIRONMENT_ID` into `.env`. Once `npm run dev` is running, open `http://localhost:3000`.